**Q: How do I get the Zoom Cobrowse SDK onto the customer-facing web page?**

The customer side loads it from a CDN, using a `<script type="module">` snippet placed in the page's `<head>`. This is the snippet from the cobrowse get-started guide in the Zoom plugin for Claude (Anthropic's knowledge-work-plugins repository):

```html
<script type="module">
  const ZOOM_SDK_KEY = 'YOUR_SDK_KEY';
  
  (function (r, a, b, f, c, d) {
    r[f] = r[f] || {
      init: function () {
        r.ZoomCobrowseSDKInitArgs = arguments;
      },
    };
    var fragment = a.createDocumentFragment();
    function loadJs(url) {
      c = a.createElement(b);
      d = a.getElementsByTagName(b)[0];
      c.async = false;
      c.src = url;
      fragment.appendChild(c);
    }
    loadJs(
      `https://us01-zcb.zoom.us/static/resource/sdk/${ZOOM_SDK_KEY}/js/2.13.2`
    );
    d.parentNode.insertBefore(fragment, d);
  })(window, document, 'script', 'ZoomCobrowseSDK');
</script>
```

It defines a `ZoomCobrowseSDK` global with a stub `init`, which stores its arguments in `ZoomCobrowseSDKInitArgs`. It then loads the SDK script from a URL containing your public SDK Key and the version, 2.13.2.